The manager of an aquatic center loses a whole working day each time she compiles figures on how her facility is performing, and she would prefer to spend that day with swim coaches and local groups.

YMCA South Australia faced the same drain and cut it with Claude. According to its Claude case study, operational reports that previously took a full day to compile can now be produced in less than 30 minutes. The reports include cross-site benchmarking, trend analysis and recommended actions. The case study says the time saved frees site managers for programs and community relationships. Devan Seamans, Head of Marketing and Technology, said the biggest shift was the ability to interpret and synthesize large, complex datasets and contexts "faster and more thoroughly than our team could do manually."